An engineering manager wants to know every time someone looked at Claude usage findings with employees' names attached, and he has been asking admins to tell him by email.

The Compliance API tracks this without the emails. A Smart Report's default rendering identifies no member, but there is also a rendering that attributes usage findings to individual, identified members. The activity `claude_insights_report_attribution_viewed`, in the feed at GET `/v1/compliance/activities`, is recorded in three situations:

1. The report was viewed or downloaded in the attributed rendering.
2. Someone inspected one of the sessions the report lists, starting from that attributed rendering.
3. An organization admin was shown which members one of the report's recommendations suggests.

He can filter with `activity_types[]=claude_insights_report_attribution_viewed` and use `report_id`, such as "insr_01HX...", to see which report was involved.